Two colleagues in the same Claude for Government tenant want numbers. A tenant administrator is building an internal dashboard that compares estimated cost across a dozen organizations. A program manager in one of those organizations wants to know which hours of the day her staff use Claude most, and how much each person uses.

They need different keys for the Analytics API. The administrator's dashboard fits a tenant usage key (beta), which is meant for tenant administrators and for teams that need usage and estimated cost for several organizations in their own tools.

The program manager should use the Analytics API with her organization's key. That is the route for a single organization's figures, and it is also the route for figures by member or by hour, which a tenant usage key doesn't provide.